After moving a meeting-minutes app to Microsoft Foundry, a PHP developer tries to bring along the SDK helper that resent declined requests to a backup model, and finds that `Foundry\Client` offers no `->beta` to call.

The helper, `RefusalFallbackMiddleware`, retries `->beta->messages` calls. Through at least version 1.22.0 of the Anthropic PHP SDK, neither `Foundry\Client` (Microsoft Foundry) nor `MantleClient` (Amazon Bedrock) has `->beta`. On those two clients the application writes the refusal retry itself, by checking `stopReason` and sending the request again with a fallback model under that provider's model ID:

```php
$message = $client->messages->create(model: $primaryId, maxTokens: 16000, messages: $messages);

if ($message->stopReason === 'refusal') {
    $message = $client->messages->create(model: $fallbackId, maxTokens: 16000, messages: $messages);
}
```